**Q: We turned on "Skip all approvals" in Claude Desktop on 3P, so I thought there would be no prompts anywhere. Why does Claude in Chrome still ask about websites?**

Claude in Chrome has extra conditions. In Claude Desktop on 3P (third-party mode), the `skipApprovalsEnabled` key allows "Skip all approvals" mode, where Claude uses tools, edits files and fetches web pages in tasks without asking. In that mode, Claude in Chrome stops asking about most websites only when two things hold: `autoModeEnabled` is `true`, and the model supports Auto mode.

Even then it covers most websites, not every one. Blocked tools stay blocked and tools set to `ask` still ask. Before changing these keys, consider that skipping approvals can put organizational data at risk.